A single `catch` block for `AnthropicServiceException` can record which kind of failure a Claude API call ran into. A batch script written with the Claude Java SDK might, for example, collect the kind of every failed call and find entries like `OVERLOADED_ERROR` or `RATE_LIMIT_ERROR`. The classification arrives as an `Optional<ErrorType>`, and the exception method that provides it is `.errorType()`.

```java
List<String> failures = new ArrayList<>();
try {
    client.messages().create(params);
} catch (AnthropicServiceException e) {
    e.errorType().ifPresent(type -> failures.add("failed: " + type));
}
```